**`AnthropicBedrock`: latest version versus earlier ones**

`AnthropicBedrock` is the SDK client for `bedrock-runtime`, known as Claude on Amazon Bedrock, and its handling of user profile IDs (which attribute requests to end customers) splits by version:

* **Latest:** accepts the ID the same way the `bedrock-mantle` client does, putting `user_profile_id` in the request body.
* **Earlier:** the request stays unattributed unless you add the ID yourself.

Upgrading has a prerequisite, which is to check which models need an earlier SDK version.